A sports-statistics company calls Claude in two ways: a chatbot uses the Claude API directly, and an analytics pipeline uses Claude in Amazon Bedrock. After an admin restricts the organization to office and server addresses, a developer tests from home. The direct Messages API call fails with a 403, while the Bedrock call succeeds.

That result is expected. IP allowlisting, a beta feature that limits covered requests to trusted IP ranges, has limits in a Claude Platform organization. It doesn't apply to Claude in Amazon Bedrock, Claude Platform on AWS, Claude Models on Google Cloud, or Claude in Microsoft Foundry. The chatbot's direct calls are checked against the list, and the pipeline's Bedrock traffic is not. The company should count the allowlist as protection for the direct route only and not rely on it for any of those four offerings.